In Claude Managed Agents (beta), an environment is the setting that decides where an agent's tools and code run. That place is always a sandbox, meaning an isolated workspace, such as a container, in which the agent runs commands and works on files. Two kinds exist. The cloud environment is managed by Anthropic and is the default. The self-hosted sandbox is one that you run on your own infrastructure.